Claude Fable 5.2 can read thinking blocks written by Claude Fable 5, so a conversation that moves from `claude-fable-5` onto `claude-fable-5-2` keeps its earlier reasoning. The reverse isn't true: Claude Fable 5 can't read the blocks that Claude Fable 5.2 produces. Claude Opus 5.5 can't either, so turns after a switch from Claude Fable 5.2 to Claude Opus 5.5 run without them.